The Claude Cookbook's Citations recipe gives guidance on ensuring that information is accurate and explainable. It suits developers who build legal summarization tools on Claude, since proper attribution and citation are crucial to the credibility of a legal summary and make it easier for legal professionals to review and verify what it says. The recipe is published at https://platform.claude.com/cookbook/misc-using-citations.